While slimming down the instructions for her claims agent, Hye-jin has been judging each edit by character count in her editor. She wants the real token size of the request before and after every cut.

Anthropic's Python SDK provides `client.messages.count_tokens` for this. It takes the model, system prompt, tools and messages, and returns the request's size as `.input_tokens`:

```python
bloated = client.messages.count_tokens(
    model=MODEL,
    system=SYSTEM_PROMPT + tool_recap,
    tools=TOOLS,
    messages=[{"role": "user", "content": f"Claim {claim['id']}: {claim['summary']}"}],
)
print(bloated.input_tokens)
```

In this example `tool_recap` is text restating the tool descriptions. Repeating the call after each trim to the prompt or tool definitions tracks prefix bloat, the excess content sent ahead of every question. In the Claude Cookbook's cost optimization guide of August 9, 2026, this call reported 13,462 tokens for the untrimmed prefix.